Nadia maintains an Express server with a dozen routes behind an app that runs inside Zoom. She doesn't want to repeat the work of identifying the Zoom user in each route.

The partner-built Zoom plugin in Anthropic's knowledge-work-plugins repository shows an Express middleware for Zoom Apps that handles this in one place. It reads `X-Zoom-App-Context`, the encrypted header of user and meeting context that Zoom sends when it loads the frontend:

```javascript
app.use((req, res, next) => {
  const contextHeader = req.headers['x-zoom-app-context'];
  if (contextHeader) {
    req.zoomContext = decryptContext(contextHeader, process.env.ZOOM_APP_CLIENT_SECRET);
  }
  next();
});
```

`decryptContext(header, clientSecret)` is the plugin's sample function that decrypts the header with `aes-256-gcm` and returns parsed JSON. When the header is present, the result is stored on `req.zoomContext`. `next()` runs either way, so `req.zoomContext` is not set on requests that lack the header.